**Does `"disabled"` really mean zero thinking, even in a turn with tool use? I'm on Claude Opus 5 and Claude Haiku 5.5.**

Yes. When a Messages API request sets `thinking.type` to `"disabled"`, Claude doesn't think at any point in the turn, and the response holds only text and tool calls. Both of your models, Claude Opus 5 and Claude Haiku 5.5, accept that value, on the condition that effort is `high` or lower. Check your effort setting if you normally run above that level.

This is different from `"between_tools"`, the value that Claude Sonnet 5.5 takes, where Claude skips up-front thinking but progress updates still come back as thinking blocks. Since you use tools, test the results: with no thinking, Claude can skip a tool call that it needs or write a tool call as plain text.